A custom UI in an iOS Zoom Meeting SDK integration is worth adopting only where the user experience requires it; elsewhere the integration stays on the default UI. That advice is the third of four practical steps, coming after a stable default UI join path and the addition of host-start and advanced features, in the Meeting SDK iOS Guide that the partner-built Zoom plugin for Claude includes in anthropics/knowledge-work-plugins.